**Q: What's in the technical route's prompt in the Claude Cookbook ticket router? Persona, structure, style?**

The persona is a technical support engineer. This is the `"technical"` route in the Python routing example of the "Basic workflows" recipe (December 19, 2024), which matches each support ticket to a specialized prompt. Its guidelines run in this order: start with "Technical Support Response:", list exact steps to resolve the issue, include system requirements if relevant, provide workarounds for common problems, and end with an escalation path if needed. Two of those are conditional, namely system requirements and escalation. For style, the prompt says "Use clear, numbered steps and technical details." Like the rest of the recipe, it demonstrates the concept and is not production code.